**How to tune compaction, tool-result clearing and memory with a test harness (Python)**

Compaction (summarizing history), tool-result clearing (dropping re-fetchable tool output) and the memory tool (persistent notes across sessions) are Claude API features whose value depends on parameters and prompts. The Claude Cookbook's advice on which one suits which workload is a set of hypotheses, since each workload has its own quirks, so measurement on your own agent decides.

1. **Pick a handful of configs**, such as a baseline and one with all three features active.
2. **Run the agent under each.** The Cookbook's example agent loop, `run_research_session`, returns `token_trajectory`, `events` and `tool_counts`.
3. **Inspect the runs.** Here `baseline` and `combo_run` are results from that loop:

```python
print(
    f"Peak context: {max(t for _, t in combo_run.token_trajectory):,} tokens "
    f"(vs baseline's {max(t for _, t in baseline.token_trajectory):,})"
)
n_memory_calls = combo_run.tool_counts.get("memory", 0)
for ev in combo_run.events:
    if ev["kind"] == "compaction":
        print(ev["turn"], ev["summary"])
```

4. **Plot the token trajectories side by side.** Clearing shows up as a step-down where old results were removed, and compaction as a larger drop.
5. **Measure what matters to you**: task quality, latency, token spend.

Repeat the process for each new use case, because settings do not carry over. A coding agent and a research agent may both use compaction, yet the `instructions` string that works for one will not work for the other. Clearing thresholds need the same per-workload tuning, as does the guidance on what the model should write to /memories.